The official ASM repository, home of the schemas for the Allotrope Simple Model, includes 65 technique schemas according to the schema overview of the instrument-data-to-allotrope skill in Anthropic's bio-research plugin. Among them are absorbance, cell-counting, flow-cytometry, gc-ms, lc-ms, liquid-chromatography, mass-spectrometry, nmr, pcr, plate-reader, raman, spectrophotometry and x-ray-powder-diffraction. The schemas are hosted at https://gitlab.com/allotrope-public/asm/-/tree/main/json-schemas/adm.